Vision in Claude Fable 5 is substantially more accurate than in Claude Opus 4.8 when interpreting dense technical images, web applications, and detailed screenshots. The higher accuracy often comes with fewer output tokens. Claude Fable 5 is also trained to use bash and crop tools when an image is flipped, blurry, or noisy.